The values `"streamable-http"` and `"stdio"` sit at different depths in the Email Integration example `server.json` for the MCP Registry (currently in preview), which offers an MCP (Model Context Protocol) server both remotely and through npm. The remote endpoint, an entry of `remotes`, names its transport in a plain `type` field:

```json
{"type": "streamable-http", "url": "https://email.example.com/mcp"}
```

For the npm package, an entry of `packages`, the value is one level deeper. Next to `registryType`, `identifier` and `version`, it is wrapped in an object called `transport`:

```json
{"registryType": "npm", "identifier": "@example/email-integration-mcp", "version": "1.0.0", "transport": {"type": "stdio"}}
```